**Half-size screenshots need doubled coordinates**

Take an application that halves the width and height of each screenshot before returning it to Claude. A click at `[200, 300]` must then be applied at `[400, 600]` on the real display, because Claude's positions are pixels of the full-display images it received, counted from a top-left origin. Scaling back up is the application's job whenever it downscales. In the Claude API computer use toolset, `computer_toolset_20260801`, this screenshot pixel space governs `coordinate`, `start_coordinate`, `region` and the position reported by `cursor_position`.